**Q: Most of my team uses Claude Code through the VS Code extension, not the terminal. We've set `CLAUDE_CODE_PROCESS_WRAPPER` already. Does the chat panel pick it up?**

It doesn't. The VS Code extension's chat panel starts outside the corporate launcher that `CLAUDE_CODE_PROCESS_WRAPPER` names, so it needs its own configuration.

Set `claudeProcessWrapper` in VS Code's user settings or remote settings. Its value can be the launcher's path, such as `/opt/corp/launcher`, or the path of a script that adds the launcher's arguments.

Review the side effects before rolling it out: `claudeProcessWrapper` also changes other behavior of the extension, such as the starting permission mode.